**Thinking of pre-warming a prompt for each of our customers just in case they log in. Any downside?**

Cost is the downside. Pre-warming the Claude prompt cache with a `max_tokens: 0` request triggers a cache write of roughly 1.25×, and every distinct prefix needs its own. Warming many prefixes speculatively can cost more than the latency you save.

Two related situations also call for skipping the pre-warm on the Claude API:

- **The prefix is small or below the cacheable minimum.** The penalty for a cold write is negligible, so there is little to gain.
- **The prefix varies per request or per user.** Nothing is shared, which leaves nothing to warm.

Pre-warming suits a large prefix that upcoming real requests will share.